# Briefing: starting a headless Zoom bot on Linux

**Subject.** This briefing covers the Zoom Meeting SDK for Linux (C++) as described by the Zoom plugin for Claude, for a team about to build a bot that joins meetings without a UI.

**Authorization rule.** The plugin's guide states that beginning March 2, 2026, apps joining meetings outside their own account must be authorized. One of three tokens is supplied in `JoinParam`, the structure holding the join parameters:

| Token | Field | Note |
|---|---|---|
| App Privilege Token (OBF) | `app_privilege_token` | Recommended for bots |
| ZAK Token (Zoom Access Key) | `userZAK` | |
| On Behalf Token | `onBehalfToken` | For specific use cases |

**Code to study.** SkeletonExample, a minimal meeting join, is the recommended starting point, and AllInOneExample is the complete demo with all features. ChatExample handles in-meeting chat, while BreakoutExample manages breakout rooms. Zoom's GitHub organization also hosts `zoom/meetingsdk-headless-linux-sample`, the official headless bot with Docker, and `zoom/meetingsdk-linux-raw-recording-sample`, which covers raw audio/video access.

**Program shape.** The guide's example program initializes the SDK, authenticates, and then runs a GLib main loop. `InitMeetingSDK()` and `AuthMeetingSDK()` are functions the example defines itself.

```cpp
#include <glib.h>

GMainLoop* loop;

gboolean timeout_callback(gpointer data) {
    return TRUE;  // Keep running
}

int main(int argc, char* argv[]) {
    InitMeetingSDK();
    AuthMeetingSDK();
    loop = g_main_loop_new(NULL, FALSE);
    g_timeout_add(1000, timeout_callback, loop);
    g_main_loop_run(loop);
    return 0;
}
```

`g_main_loop_new` creates the loop, `g_timeout_add` registers `timeout_callback` with the value 1000, and `g_main_loop_run` starts it. Returning `TRUE` from the callback keeps it running.